Managed Agents is listed as "Not available" for programmatic tool calling, so an application built on it cannot use the feature. Programmatic tool calling means that Claude writes code in a code execution container and that code calls your tools, which lowers latency and token use in multi-tool workflows. The Messages API is the sole API listed as offering it. It does so for select models on the Claude API, Claude Platform on AWS, Claude Models on Google Cloud (Anthropic managed), and Microsoft Foundry (hosted on Anthropic).